When something goes wrong with an MCP task, where the problem shows up depends on what broke. Under SEP-1686 (created 2025-10-20), which records the experimental tasks feature of the `2025-11-25` Model Context Protocol specification, a protocol-level issue comes back as an ordinary JSON-RPC error response, and this mechanism is called a protocol error. If instead the request being executed by the task fails, the failure surfaces in the status of the task, and that mechanism is called a task execution error. Those are the two channels the proposal defines.